The `frontend-webapp-builder` skill is an illustration in the skill-creator guide, which comes with Anthropic's plugin-dev plugin. It shows how to plan an asset, meaning a file used in Claude's output rather than loaded into context. The skill would serve queries like "Build me a todo app" or "Build me a dashboard to track my steps." Since a frontend webapp needs the same boilerplate HTML/React each time, the guide suggests storing an `assets/hello-world/` template that contains the boilerplate project files.